Cash-flow-snapshot, the forecasting skill in Anthropic's small-business plugin, names four kinds of risk flag. Late-payer risk applies when a customer's habitual lateness moves an invoice out of a forecast window, as in the skill's example of a USD 8,400 invoice shifting from the 30-day window to day 48. Payroll crunch covers a projected shortfall at payday. The thin data warning marks a customer with too few payments on record, whose confidence band defaults to ±30%. The no-connector warning means the run used CSV data only, without real-time AP (accounts payable) or recurring cost data, so bands are wider than normal.